`data_refreshed_at` appears in each response from Claude Platform's Usage and Cost Analytics API (beta) and marks where complete data ends. Data typically lands within 4 hours, though it can take up to 24 hours. For stable results, set `ending_at` at or before a `data_refreshed_at` value that an earlier response gave you. Even closed months can still be revised, so the invoice is the place to look for billed amounts.